Picture a job that reads every activity type from Anthropic's Compliance API and moves `created_at.gte` up to its last run time. At 15:10 it reads everything through 15:10. Afterward, an attestation change stamped 15:04 becomes queryable, and the next request starts past it. The job misses that Security posture event even though it applies no `activity_types[]` filter. Such an event is a late activity in the Activity Feed, and any integration that requests only newer activities misses it, including one that ingests the whole feed.